Open is the default publishing setting for the organization's library on the Claude Team plan. The library is where members publish skills and plugins they built so that everyone in the organization can find and use them. Owners can select Requires review or Off instead, in admin settings on claude.ai.